"The golden age of the security engineer" is how one Anthropic security lead described the present, because the tools she had always wished for are now ones she can build. She pointed to a human limit as well: past a certain number of alerts in a day, a reviewer goes into less detail. Her team, she said, "can't scale to meet the needs of Anthropic without augmenting with something like Claude." The speaker was Jackie Bow, who leads Anthropic's Detection Platform Engineering team.